A food bank's volunteer coordinator, who also codes, needs Claude to write shift reminder messages from a roster. She knows what a good reminder looks like and can check the output against last month's messages, but she has never written instructions for a language model and has nothing on the page yet.

The Claude Cookbook has a recipe for this gap, called metaprompt. It is a prompt generator packaged as a notebook, and Anthropic points developers who lack a first draft to it. The file is `misc/metaprompt.ipynb` in the `anthropics/claude-cookbooks` repository, and Anthropic's link opens it in Google Colab:

https://colab.research.google.com/github/anthropics/claude-cookbooks/blob/main/misc/metaprompt.ipynb

The generated prompt counts as a starting draft. Anthropic's prompt engineering guide assumes that such a draft exists, together with success criteria and ways to test them, so the coordinator can go on to improve it from there.